Nothing leaves a shipping-container leasing company's Kubernetes cluster without an explicit rule. The engineer setting up Claude's access to the fleet server turned on the chart's outbound policy and assumed that it covered every pod the chart creates.

In the Claude Enterprise MCP tunnel stack, `networkPolicy.egress.enabled: true` limits egress for the tunnel pods. Under default-deny egress, the Helm chart's other pods need rules that the operator writes, selecting them by the `app.kubernetes.io/component` label:

| Label value | Allow |
| --- | --- |
| `cert-renew` | DNS, Kubernetes API server |
| `setup` | DNS, Kubernetes API server, and one path out |

For `setup`, the path out is either `api.anthropic.com` on port 443 or the company's forward proxy. This company sends outbound traffic through a forward proxy, so the engineer allows that. The `cert-renew` rule needs only DNS and the Kubernetes API server.